**The "Search and tools" menu**

The "Search and tools" menu in Claude lets users disable tools that come from their connectors, including custom connectors to remote MCP servers. Two kinds of tools are worth turning off there: those that aren't relevant to the current conversation, and those the user doesn't want Claude to be able to invoke. Such tools can read or change data in connected applications, depending on how the server's developer defined them.